An engineering firm has new rules for screening staff prompts to Claude. The developer wants to watch which real requests the rules would reject before anyone is interrupted.

Inference hooks, available to Claude Enterprise organizations, send requests to the firm's AI security server for an allow or deny verdict, and they run in one of three states:

- **Off:** **Enforce verdicts** is off. The server receives no contact and nothing gets inspected.
- **Shadow:** **Enforce verdicts** is on and **Mode** is **Shadow mode**. The server sees the checked items and answers, but a deny stops nothing.
- **Enforcing:** **Enforce verdicts** is on and **Mode** is **Allow the request** or **Block the request**. A deny blocks the request.

Shadow matches the developer's aim. He must turn **Enforce verdicts** on for it, since leaving it off would send his server no traffic at all.